After an event, a suggested 3-4 emails across 7-10 days thank attendees with key takeaways or recordings, round up the event's resources, present a related offer or next step, and ask for feedback by survey. For a launch, 4-6 emails across 2-3 weeks go from teaser or pre-announcement to the full announcement, a feature spotlight or use case, social proof and early results, a limited-time offer or bonus, and a last chance or reminder. Both outlines, event follow-up and product launch, are templates in the email-sequence skill of Anthropic's Marketing plugin.